# How to start Claude Code on Microsoft Foundry for the first time

The Claude Code CLI sets up Microsoft Foundry without an interactive wizard, which makes it different from Amazon Bedrock and Google Cloud's Agent Platform. You configure it with environment variables before you launch it. These steps assume that your Azure resource, your Claude deployments and your credentials already exist.

**1. Turn on Foundry and name the resource.**

```bash
export CLAUDE_CODE_USE_FOUNDRY=1
export ANTHROPIC_FOUNDRY_RESOURCE=my-resource
```

**2. Point each model family at a deployment.** For every model you deployed, its variable takes the name you gave the deployment. In this example each deployment is named after its model ID:

```bash
export ANTHROPIC_DEFAULT_OPUS_MODEL='claude-opus-4-8'
export ANTHROPIC_DEFAULT_SONNET_MODEL='claude-sonnet-5'
export ANTHROPIC_DEFAULT_HAIKU_MODEL='claude-haiku-4-5'
```

PowerShell users write the same three settings in this form:

```powershell
$env:ANTHROPIC_DEFAULT_OPUS_MODEL = "claude-opus-4-8"
$env:ANTHROPIC_DEFAULT_SONNET_MODEL = "claude-sonnet-5"
$env:ANTHROPIC_DEFAULT_HAIKU_MODEL = "claude-haiku-4-5"
```

**3. Launch from the project.** Change into your project directory and run:

```bash
claude
```

Claude Code takes `CLAUDE_CODE_USE_FOUNDRY` and the rest of the Foundry variables from the environment. It connects to your Azure resource when you send the first prompt.

**4. Confirm the provider.** Type `/status` in the session. A correct setup lists `Microsoft Foundry` on the API provider line, together with the resource name you set (here `my-resource`) or the base URL if you configured one instead.